`client.Beta.Agents`, `client.Beta.Environments` and `client.Beta.Sessions` are entry points for Claude Managed Agents in the Anthropic C# SDK. The first creates agents, the second creates environments, and the third starts sessions that pair an agent with an environment. Managed Agents is a beta feature, so all three hang off `client.Beta`, and each method under them adds the beta header to its request automatically.

```csharp
using Anthropic.Models.Beta.Environments;

var environment = await client.Beta.Environments.Create(new()
{
    Name = "my-dev-env",
    Config = new BetaCloudConfigParams { Networking = new BetaLimitedNetworkParams() },
});
```